Three tasks face a native desktop app on Linux that embeds the Zoom Video SDK: fitting the SDK's initialization and join steps into the app lifecycle, drawing video into the app's window surface, and taking care with threading. In the exact wording, the items are "integrate SDK init/join into your app lifecycle", "render video into your window surface" and "handle threading carefully". That list of guidance for native UI apps comes from the Zoom plugin for Claude (`partner-built/zoom-plugin` in anthropics/knowledge-work-plugins), in the example named Qt/GTK Integration (Linux).